An online pottery seller has an agent on Claude Platform that rewrites descriptions for the whole catalog while the shop owner sleeps. Some runs wander for many requests, and the developer wants the model itself to know how much room is left.

A task budget fits this unattended loop. It is one token allowance shared by every request in the loop, and the model sees it counting down. That differs from `max_tokens`, which limits a single response and is invisible to the model.

Sizing needs care. A budget that is too tight can make the model stop early or scale the task down, for example by finishing only part of the catalog. The developer should set it above what healthy runs need and check quality on an eval. A budget is a signal that nothing enforces, so it works best alongside a stop in code, such as a cap on calls.